Two headers and one matching permission are what a hand-written cURL request needs before it can read the groups of a Claude Enterprise (claude.ai) organization. The `anthropic-version` header names the API version, and `x-api-key` holds the credential. That credential is an Enterprise Admin API key, and its scope has to fit the call, as `read:rbac_groups` does for a group `GET`.

```bash
curl https://api.anthropic.com/v1/organizations/rbac_groups \
  -H "anthropic-version: <API version>" \
  -H "x-api-key: $ANTHROPIC_API_KEY"
```